`stop_reason` is the value on which the canonical client tool loop of the Claude API is keyed. The loop is a `while` loop for tools that the application executes:

1. Send a request with the `tools` array and the user message.
2. Claude responds with `stop_reason: "tool_use"` and one or more `tool_use` blocks.
3. Run each tool and format the outputs as `tool_result` blocks.
4. Send a new request with the original messages, the assistant's response, and a user message holding the `tool_result` blocks.
5. Repeat from step 2 while `stop_reason` is `"tool_use"`.